One tool on an MCP server may need a different permission policy from the rest of that server's tools. In the Claude Managed Agents beta, you identify it by the name its server reports and put that value in the `name` field of a `configs` item on the `mcp_toolset`. This is the same override mechanism that the agent toolset offers. The Python sketch below uses a placeholder for the reported name:

```python
{
    "type": "mcp_toolset",
    "mcp_server_name": "github",
    "default_config": {"permission_policy": {"type": "always_ask"}},
    "configs": [
        {
            "name": "<reported tool name>",
            "permission_policy": {"type": "always_allow"},
        },
    ],
}
```